**Reasoning carryover widens in Claude Sonnet 5.6**

Reasoning carryover means that a model reads the thinking blocks that another model left in a conversation. Claude Sonnet 5.6 does this for more models than Claude Sonnet 5.5. It reads blocks from Claude Opus 5.5 and Claude Opus 5, which Claude Sonnet 5.5 can't read. A conversation therefore keeps its reasoning when it arrives at Claude Sonnet 5.6 from either of those Opus models, and also when it arrives from Claude Sonnet 5.5. Claude Opus 5.6 is not among the accepted origins.